**`CustomToolUseID` (Go SDK, Claude Managed Agents, beta)**

`CustomToolUseID` is a field of `anthropic.BetaManagedAgentsUserCustomToolResultEventParams`, the Go struct for the result of a custom tool that your application runs. It identifies the call that the result answers. The value is the ID of the `agent.custom_tool_use` event, a session event ID that looks like `sevt_abc123`.

```go
result := &anthropic.BetaManagedAgentsUserCustomToolResultEventParams{
    CustomToolUseID: "sevt_abc123", // ID of the agent.custom_tool_use event
    Content: []anthropic.BetaManagedAgentsUserCustomToolResultEventParamsContentUnion{{
        OfText: &anthropic.BetaManagedAgentsTextBlockParam{Text: "All 42 tests passed."},
    }},
}
```